**Is there a log entry when evidence gets sent in for our organization's verification?**

I'd like to know who submitted it and which verification it belonged to.

The Compliance API records this as the activity type `verification_evidence_submitted`, returned by `GET /v1/compliance/activities`. It means that verification evidence was submitted for an organization's verification. Three fields answer your questions:

- `actor` identifies who performed the activity.
- `verification_id` is a string holding the tagged ID of the verification that the evidence was submitted for.
- `verification_type` is a string giving the type of that verification.

The activity can also carry the optional fields `id`, `created_at`, `organization_id` and `organization_uuid`, and the last two may be null.